# How to take an external key from creation to deletion in Go

With the Anthropic Go SDK (anthropic-sdk-go), an organization's external keys are reached through the beta service `client.Beta.Organization.ExternalKeys`. Its six methods (`New`, `Get`, `Update`, `List`, `Delete`, `Validate`) all target paths that begin with /v1/organizations/external_keys. In the snippets, `externalKeyID` is the key's ID as a string, and the params values are left empty for you to fill in.

**1. Create the key.** `New` posts to /v1/organizations/external_keys and returns `*anthropic.BetaExternalKey`.

```go
var newBody anthropic.BetaOrganizationExternalKeyNewParams
key, err := client.Beta.Organization.ExternalKeys.New(ctx, newBody)
```

**2. Validate it.** `Validate` posts to /v1/organizations/external_keys/{external_key_id}/validate. Pass the context and the ID and nothing more, since it accepts no params struct. The result is `*anthropic.BetaOrganizationExternalKeyValidateResponse`.

```go
check, err := client.Beta.Organization.ExternalKeys.Validate(ctx, externalKeyID)
```

**3. Read or change it.** `Get` issues GET /v1/organizations/external_keys/{external_key_id}, and `Update` issues POST to the same address. Like `New`, each returns `*anthropic.BetaExternalKey`.

```go
key, err = client.Beta.Organization.ExternalKeys.Get(ctx, externalKeyID)

var updateBody anthropic.BetaOrganizationExternalKeyUpdateParams
key, err = client.Beta.Organization.ExternalKeys.Update(ctx, externalKeyID, updateBody)
```

**4. Browse the collection.** `List` issues GET /v1/organizations/external_keys and returns `*pagination.PageCursor[anthropic.BetaExternalKey]`.

```go
var query anthropic.BetaOrganizationExternalKeyListParams
page, err := client.Beta.Organization.ExternalKeys.List(ctx, query)
```

**5. Delete it.** `Delete` issues DELETE /v1/organizations/external_keys/{external_key_id}. Its return type is `*anthropic.BetaOrganizationExternalKeyDeleteResponse`, so store it in a separate variable from `key`.

```go
deleted, err := client.Beta.Organization.ExternalKeys.Delete(ctx, externalKeyID)
```